Each morning a handful of new incident reports reach an operations engineer, and her script rebuilds the whole graph of vendors, systems and people from scratch, rewriting every entity profile along the way.

The Claude Cookbook guide "Knowledge graph construction with Claude" describes incremental updates that avoid the rebuild. When a new document arrives:

1. Extract its entities.
2. Resolve them against the existing canonical set, meaning the deduplicated entities already in the graph, and not against each other.
3. Add only the new edges.

Profiles follow a separate rule: an entity is re-summarized only when its set of source documents changes materially. A vendor that no new report mentions keeps its summary. In the guide, `claude-haiku-5-5` does the extraction, and `claude-sonnet-5-5` does the resolution and summarization.